A developer at a bookkeeping firm has a script that pulls figures out of many client statements, but the answers come back as bare text and he loses track of which answer came from which file.

The `extract_info` function in the Claude Cookbook recipe "Using Haiku as a sub-agent" (March 13, 2024) avoids this by returning the file path alongside the text. Written in Python for the Claude API, it calls the recipe's helper `pdf_to_base64_pngs`, which renders each PDF page as a base64-encoded PNG, then sends those images and the prompt to Claude Haiku 5.5. Here `client` is `Anthropic()` and `MODEL_NAME` is `"claude-haiku-5-5"`.

```python
def extract_info(pdf_path, haiku_prompt):
    base64_encoded_pngs = pdf_to_base64_pngs(pdf_path)
    messages = [{
        "role": "user",
        "content": [
            *[{"type": "image",
               "source": {"type": "base64", "media_type": "image/png", "data": png}}
              for png in base64_encoded_pngs],
            {"type": "text", "text": haiku_prompt},
        ],
    }]
    response = client.messages.create(model=MODEL_NAME, max_tokens=2048, messages=messages)
    return "".join(block.text for block in response.content if block.type == "text"), pdf_path
```

Every result is a tuple: extracted text first, `pdf_path` second.